**Python examples use `input_transformations`, but I'm in Go and a teammate is in Java. Same field names?**

The casing differs by Claude SDK. These are the three fields involved in handling thinking blocks that fail the prefix check, which compares returned thinking with the conversation that produced it:

| Python | Java, PHP | C#, Go |
| --- | --- | --- |
| `prefix_mismatch_behavior` | `prefixMismatchBehavior` | `PrefixMismatchBehavior` |
| `input_transformations` | `inputTransformations` | `InputTransformations` |
| `block_binding` | `blockBinding` | `BlockBinding` |

So in Go you read dropped blocks from `InputTransformations` on the response, and your teammate uses `inputTransformations` in Java. The mismatch setting sits inside the block binding, part of the thinking configuration. It is in beta and needs the `thinking-binding-controls-2026-08-01` header, plus `compact-2026-09-04` when you use compaction.